**Which Ruby version do I need to call the Claude API, and what's the gem called?**

The gem is `anthropic`, which is the Anthropic Ruby SDK, and it works in any application running Ruby 3.2.0 or higher. Add it to your application's `Gemfile` through Bundler:

```bash
bundle add anthropic
```

Check your interpreter before you run that command, because Ruby 3.2.0 is the SDK's minimum requirement and an application on Ruby 3.1 falls below it. Once the gem is in the bundle, your Ruby code reaches the Claude API through a client object created with `Anthropic::Client.new`.